Benchmarking a food bank against its peers through Form 990 filings, which are nonprofits' published financial statements, would have meant hiring a consulting firm at one Texas organization, but it was done with Claude. Work of this kind, which the team would not previously have attempted, was the largest effect of Claude so far in the view of Montgomery County Food Bank's President and CEO, Scott Burns. Anthropic's case study quotes his summary: "We're doing things we wouldn't have done but for Claude."